**Confirming that telemetry reaches the collector**

The check for a working telemetry export from Claude Desktop on third-party (3P) happens on the collector side: send a message in the app, then inspect the request logs that the OpenTelemetry collector keeps. Do this after restarting the app if the collector address or the routing headers were just changed. A restart is needed because the app reads `otlpEndpoint` and `otlpHeaders` only at launch.